**`workflows`: disabled versus `null`**

`workflows`, the setting for dynamic workflows on a Claude Managed Agents (beta) agent, reacts in opposite ways to two values. `{"type": "disabled"}` turns the feature off, and it remains off until some later update turns it on. `null` turns it on, since `null` selects the default and the default is enabled. `subagents` follows identical rules. Both belong to the `multiagent_20261001` type, not available on Amazon Bedrock.

```json
{
  "multiagent": {
    "type": "multiagent_20261001",
    "workflows": { "type": "disabled" }
  }
}
```